**Q: My users stopped seeing approval cards for connector writes in the Claude tab when they're in Auto. Is that a bug, and can I bring the cards back?**

It was a deliberate change. On third-party deployments, Claude Desktop v19.39161.1 (December 17, 2026) changed Auto in the Claude tab so that Auto's safety check decides on most write tools of built-in connectors, where an approval card used to appear. Scheduled tasks follow the same rule.

Some cards remain: Microsoft 365 tools that send messages or change events still ask. For any other tool where you want a person to approve the write, set that tool to `ask` in `toolPolicy`, and its approval card stays.